In "The AI Investment Firm," Anthropic advises quantitative and systematic firms to start with Claude Code inside the research codebase. The guide lists two processes that set these firms apart from other kinds of investment firm. One is agent fleets that propose, implement, and score signals. The other is replicating papers on the firm's internal data.